`next_page` is the response field that moves you through the Admin API's list of customer-owned buckets for Enterprise Frontier Safeguards (EFS, in beta). Call `GET /v1/organizations/external_storage`, take `next_page` from the response, and send it as `?page=` on the following call. The newest records come first. A page holds 20 of them by default, and passing `?limit=` raises that to as many as 1,000.